# One deployment over time, as Terraform reads it

This timeline follows a hypothetical Claude Managed Agents deployment, a configured instance of an agent, through the `anthropic_beta_deployment` data source of the Anthropic Terraform provider (`anthropics/anthropic`, public beta).

**Creation.** The read-only `created_at` attribute records when the deployment was created. Alongside it, the data source returns `id`, `name`, `description` and `metadata`, a map of arbitrary string keys and values limited to 16 pairs. The `agent` attribute identifies the agent being run, resolved to a concrete version, through a String `id` and a Number `version`.

**An update.** The time of the most recent update appears in `updated_at`.

**A pause.** The computed `status` reads `paused`, and `paused_reason` says why. That attribute is non-null exactly while the status is `paused`, so it is null whenever the status is `active`.

**Archiving.** The `archived_at` attribute, null until now, holds the time of archiving. The status reads `active`, since archived deployments report `active` with `archived_at` set.

**Finding it afterward.** The `find_one_by` argument offers five optional filters: `agent_id`, `created_at_gte`, `created_at_lte`, `include_archived` and `status`. The two time filters are inclusive, matching deployments created at or after one time and at or before another. The lookup below sets `include_archived` to true and leaves out `status`, which cannot be combined with it.

```hcl
data "anthropic_beta_deployment" "archived" {
  find_one_by = {
    agent_id         = var.agent_id
    created_at_gte   = var.window_start
    created_at_lte   = var.window_end
    include_archived = true
  }
}
```